Cyera's AI team rolled out Claude Cowork to the entire company in 17 days, after a brief pilot in which it iterated on feedback from cross-departmental leaders. Anthropic's case study attributes the rapid adoption to a full day of livestreaming that showed the tool's capabilities, office hours twice a week, and 20 dedicated sessions for specific departments. Close partnership with the data and RevOps (revenue operations) teams also helped, by making sure the tool gave actual value to a wide range of employees.